**Q: Sonnet 5 on the 1M window auto-compacts around 934K tokens, correct?**

That was the earlier threshold. Claude Code 2.1.247 changed Sonnet 5's default auto-compact window, the context size that determines when Claude Code compacts a session automatically, to the model's full 1M context. As a result, Sonnet 5 sessions on the 1M window auto-compact at about 967K tokens instead of about 934K. Both figures are approximate, and the change concerns the default window for Sonnet 5 specifically. If you are on 2.1.247 with that default and the 1M window, about 967K is the number to expect.